**Can a chatbot be limited to a single tool call and still make small talk?**

Hello! I'm new to tool use on the Claude API. My assistant has a weather tool, but lots of messages are just "thanks" or "good morning". I'd like a ceiling of one tool call per reply without making Claude fetch the weather every time. Is there a middle setting?

**Answer:** Yes, and it uses the default `tool_choice` type, `auto`. Pair that type with the flag that turns off parallel calls:

```json
{"type": "auto", "disable_parallel_tool_use": true}
```

Send this object as `tool_choice`. It sets an upper limit of one tool call in each response and sets no minimum. Claude remains free to answer "good morning" in plain text without touching any tool, so your code should handle responses both with and without a `tool_use` block.